**"List the CAs in use"**

"List the CAs in use" is the opening step before revoking a certificate authority (CA) on a Claude Enterprise MCP tunnel. It prints the CA fingerprint of every install of the tunnel, counting stopped installs and those that share a cluster or host. On Helm, each install is queried with its own name and cluster context; on Docker Compose, from its own deployment directory. An added host relies on its first host's CA. Research preview tunnels need release 3.0.0 or later.